**Q: Our services use several languages. What is the thing that retries Claude refusals called in each SDK? Searching for the Python name in Java finds nothing.**

The beta client-side refusal fallback middleware, which retries refused Create a Message calls using a fallback list, is named differently in each Claude SDK. Java calls it an interceptor, and C# calls it a handler.

| SDK | Name |
| --- | --- |
| Python | `BetaRefusalFallbackMiddleware` |
| TypeScript | `betaRefusalFallbackMiddleware()` |
| C# | `BetaRefusalFallbackHandler` |
| Go | `betafallback.BetaRefusalFallbackMiddleware()` |
| Java | `BetaRefusalFallbackInterceptor` |
| PHP | `RefusalFallbackMiddleware` |
| Ruby | `Anthropic::BetaRefusalFallbackMiddleware` |

The PHP name is the only one without "Beta" in it. If any of your code uses the Rust SDK or the `ant` CLI, you won't find an equivalent, because neither has the middleware.